**Leaked, lost or being rotated: the cases that call for a new secret**

Suppose a team runs Claude Code cloud sessions on its own infrastructure and suspects that someone outside the team saw the credential its runners start with. Ordinary rotation is the wrong response there; the team should work through the suspected-compromise steps in the "Deploy to production" guide for Claude Code. Losing the credential, or wanting to rotate it, also means replacing it, through the regular rotation steps. That credential is the environment secret of a self-hosted environment, a feature in public beta for Team and Enterprise plans.